Protecting an MCP app server from abuse is treated as its own subject in Anthropic's `mcp-server-dev` plugin. A developer looking for guidance on response caching, on `trust proxy`, on rate limiting in tiers, or on Anthropic's egress CIDR ranges will find all four in one place: the `build-mcp-app` skill's reference file `references/abuse-protection.md`, in the repository anthropics/claude-plugins-official.